The `compaction` block returned by Claude API on-demand compaction (beta `compact-2026-09-04`) enters the conversation on the first request sent after it arrives. That request is said to adopt it. It goes at the very start of `messages` in one of two accepted forms: an `assistant` message containing just the block, or the first content block of the first kept message (the earliest message that was not summarized). All later requests keep the block in first position.